A freelancer juggles Google Cloud projects for a florist, a climbing gym, and a comic-book shop. About to wire up Claude for the comic shop's back-issue descriptions, she can't remember which client's project her terminal last pointed at.

One gcloud command answers that. It prints the project that gcloud is using right now:

```bash
gcloud config get-value project
```

The check is handy while setting up Claude Models on Google Cloud (Anthropic managed), because the project ID turns up in several places. It goes into the command that grants the `roles/claude.user` IAM role, into the command that enables the two required services, and into the `ANTHROPIC_GOOGLE_CLOUD_PROJECT` environment variable. Roles are granted per project and each project has its own Anthropic organization, so the freelancer compares the printed value with the comic shop's project before she copies it anywhere.